A database consultant defined three helper agents for her Python app and labeled each one "Helper". When she asks about slow queries, the tuning specialist she wrote doesn't get the work, and she is considering keyword routing code of her own.

The Claude Agent SDK already routes tasks to subagents, which are separate agent instances spawned by the main agent. Claude automatically decides when to invoke one based on the task and each subagent's `description`. Her fix is to write clear, specific descriptions so that Claude can match tasks to the right subagent. A `performance-optimizer` subagent described as "Performance optimization specialist for query tuning" fits a prompt about optimizing queries.

```python
from claude_agent_sdk import ClaudeAgentOptions, AgentDefinition

options = ClaudeAgentOptions(
    allowed_tools=["Read", "Grep", "Glob", "Agent"],
    agents={
        "performance-optimizer": AgentDefinition(
            description="Performance optimization specialist for query tuning",
            prompt="Find slow queries and suggest improvements.",
            tools=["Read", "Grep", "Glob"],
        )
    },
)
```